**Q: Promotion versus a new decision-maker title: does the Common Room plugin's guide distinguish them?**

It lists them as two separate job/professional signals. In the Contact Signals Interpretation Guide, a reference file for the Common Room plugin's contact-research skill, a promotion at the same company means growing influence, and the relationship becomes more valuable as a result. A title change to a decision-maker role gets a direct instruction: "Upgrade the relationship strategy." The promotion entry describes how the relationship's worth is rising, while the decision-maker entry tells the seller to change how the relationship is handled.